`ZOOM_SDK_VERSION` is the macro that the Zoom plugin's Meeting SDK Linux scenarios guide (anthropics/knowledge-work-plugins) tests to detect the SDK version at compile time. When its value is at least 51500, which stands for v5.15.0, the guide's code defines `USE_OBF_TOKEN`, a flag named for the OBF token, one of the credentials that a bot can authenticate with.

```cpp
// Version detection at compile time
#if ZOOM_SDK_VERSION >= 51500  // v5.15.0
    #define USE_OBF_TOKEN
#endif
```